**We published a connector a while back, and our team keeps debating whether people use it mostly from Claude Code or from Cowork. I heard the metrics dashboard splits that out. True?**

That's correct. Claude's connector dashboard has a usage-by-product part that shows a published connector's tool calls in Claude, Claude Code, Cowork and other Claude products. Comparing the tool calls in Claude Code with those in Cowork would answer your team's question. The dashboard, which Anthropic announced as a public beta on June 8, 2026, is for connectors published in the Claude connector directory. Its adoption part separately reports total tool calls, together with active users and directory rank over time.